**I want to evaluate cost versus quality for our Claude app but don't know where to begin. What comes first?**

Begin with a small test suite. Take a few tasks from your production logs, weighted to resemble real traffic, and give each an outcome check: the tests pass, the ticket closed, the row count is correct. Log cost per task alongside the score.

Next, establish baselines. Run the Claude model tiers across effort levels instead of only at the default, then plot score against spend. That plot sets the bar for anything more elaborate. A multimodel configuration, such as an advisor or an orchestrator, has to beat the single model's whole curve, so outperforming one default-effort point isn't enough.